An agent's commands sometimes have to call a service that requires a secret, while you would rather the sandbox never contain it. Self-hosted Claude Managed Agents handles this by giving the sandbox a placeholder and having the egress gateway insert the actual value into the requests that the agent makes. The feature to set up for this is environment variable credentials.